Interleaving several candidate setups over identical tasks, with today's setup always in the mix as the baseline, is how latency candidates for a Claude API workload get compared on an eval. Each candidate is a configuration, one mix of model, effort and thinking. The measured search names such a run a pass. If it spans the entire eval minus whichever tasks were set aside, the term is full pass.